Halfway through writing a `while` loop that sends messages, matches tool calls to methods and returns results, a developer at an embroidery shop stops. His class for the stitching software's desktop already works, and he would rather not own the loop.

The tool runner in the Claude Python SDK runs that agentic loop. He puts the instance of his beta computer toolset driver in `tools`. `MyDesktop` is his subclass of `BetaAbstractComputerToolset20260801`, `display` wraps the desktop, and `ask_user` asks a person.

```python
from anthropic import Anthropic

client = Anthropic()
with MyDesktop(
    display,
    confirm=lambda context: ask_user(f'Allow the "{context.member}" tool?'),
) as desktop:
    runner = client.beta.messages.tool_runner(
        model="claude-opus-5-6",
        max_tokens=1024,
        tools=[desktop],
        messages=[{"role": "user", "content": "Open the logo design."}],
    )
    for message in runner:
        print(message)
```

The `confirm` callable is required when `type` or `key` is enabled, and `context.member` gives it the tool's name.